The blind spot of a bottom-up sweep concerns cost searches over a Claude model × effort grid, in which each cell is one model tier at one effort level. Such a sweep starts low and has no trigger to move to a higher tier while quality is fine. If a lower tier meets the quality bar while costing a lot, the search stays on that tier. The cell one tier up at low effort, which may be both cheaper and better, is then never tested. One added probe of that cell closes the gap.